**Reasoning first, verdict second**

To decide whether a retrieval augmented generation (RAG) system answered correctly, a model can read the system's Generated Answer next to a known Correct Answer, explain its comparison, and then give a verdict. Anthropic's Claude Cookbook RAG guide of July 2, 2024 does this in its end-to-end evaluation. Inside an outer `<content>` element, the reasoning goes in `<explanation>` and the ruling follows in `<is_correct>`, for example `<is_correct>true</is_correct>`. Claude 3.5 Sonnet filled this judge role when the guide's results were recorded.